Whether a feature can be used under zero data retention (ZDR) is recorded as a status, and for appending system instructions partway through a Claude conversation that status is eligible. The eligibility is not unconditional, because Covered Models are subject to restrictions. Still, the instruction itself does not rule ZDR out. The feature in question is mid-conversation system messages, sent to `/v1/messages` as entries with `role: "system"`.